**Getting a sibling directory's skills through Claude Code settings**

A developer who wants a sibling package's skills available through a settings file must meet two conditions: run Claude Code v2.1.349 or later, and list the directory in `.claude/settings.local.json`. Even then, the sibling's CLAUDE.md and `.claude/rules/` files stay unloaded, because this route doesn't load them. These limits apply to directories added with the `additionalDirectories` setting, which still lets Claude read and edit the files in each listed directory.